Async tools carry a cost that matters for fast tools on the Claude Messages API. The feature has the application answer a call with a `status: "running"` result first and send the outcome later, and that later delivery usually takes another request and another response. For a tool that returns in seconds, an ordinary `tool_result` block containing the outcome is simpler. The async pattern is meant for custom tools that take minutes.